**An eval round takes hours and the process sometimes dies near the end. How should the runner save results so those hours aren't wasted?**

Have it append to `results.jsonl` the moment each case finishes. That is how a runner works in the hill-climbing loop for a Claude-powered app (`/claude-api hillclimb`), where every round reruns a fixed eval after a change. If the process crashes, everything that already completed is on disk.

The file gets one JSON line per (case, rep) pair, where a rep is one repetition of a case. `prompt_id` and `rep` identify the pair, so two reps of `case_17` produce two lines (other fields omitted):

```json
{"prompt_id": "case_17", "rep": 0}
{"prompt_id": "case_17", "rep": 1}
```